`allow` is one of three possible `evaluated_permission` values on a custom tool call in Claude Managed Agents, which is in beta. A custom tool is a tool that your application executes for the agent. When a call arrives with `allow`, the application does two things: it runs the tool, and it sends the result back to the session. The other two values, `ask` and `deny`, call for different handling.